**Q: Can't find an off switch for the Compliance API since we got EFS. Also, did it leak up to our parent org?**

You can't disable it yourself. In a Claude Console organization that has Enterprise Frontier Safeguards (EFS, in beta), the customer can't turn the Compliance API off. It came on and began recording activity when the organization got access.

As for the parent, no. When a Claude Console organization has a parent organization, the Compliance API spreads neither to that parent nor to the other organizations under it. A different relationship does carry it, though: accepting the EFS terms turns the Compliance API on for any other eligible organization linked to your Verification Portal profile.